**When a Bedrock gateway stops being a Bedrock endpoint**

Amazon Bedrock streams in a binary event-stream format, so a gateway that turns the stream into server-sent events has ceased to serve the Amazon Bedrock API. Check whether that gateway takes Anthropic Messages API requests too. If it does, stop pointing Claude Code at it with `CLAUDE_CODE_USE_BEDROCK`, treat it as an LLM gateway, and connect through `ANTHROPIC_BASE_URL`.